Developers at Sofia's company often re-open an earlier Claude Code session, read through it, and think for a while before typing anything. Sofia administers the self-hosted runner, and she heard complaints that such sessions were let go before people had sent their next request.

A runner flag fits this pattern. Claude Code 2.1.359 (January 5, 2027) added `--ready-idle-counts-as-idle` to the self-hosted runner. It concerns a session that was re-opened with nothing to run. Without the flag, the runner releases that session at `--startup-timeout-min`. With the flag, the runner keeps it until `--release-idle-session-min` instead. Sofia adds `--ready-idle-counts-as-idle` to the runner's options and confirms that `--release-idle-session-min` gives people the time they need, because that value now decides when these re-opened sessions are released.